`/memory` in Claude Code opens a selected memory file, such as CLAUDE.md, in your editor, and what happens to the session depends on the kind of editor. A GUI editor such as VS Code shows the file in a separate window, and the session stays usable while the file is open. A terminal editor such as Vim takes over the terminal until you exit it.